While reading the response to a rule he had just created, Viktor, a backend developer, noticed `"condition": null` inside `match` and planned to put an extra filter there on his next request.

The Claude API does not let him. In a Bundle Domain, the network rule that allows or blocks requests for a Claude Tag Bundle, `condition` holds a CEL expression that the covered requests fit in addition to the other match fields. Null means the rule has no such expression. The field appears in what the beta Create Bundle Domain endpoint returns, but this API cannot set it.

Viktor should treat `condition` as something to read and display. To narrow a rule he creates, he uses the fields that the request's `match` accepts: `hosts`, `methods`, `path_patterns` and `ports`.